Three follow-up needs after setting up Anthropic's commercial-legal plugin each have a flag. To repeat the interview on an already-configured plugin, pass `--redo`. To test integrations again and do nothing else, pass `--check-integrations`. To redo just the playbook section for the sales or purchasing side, pass `--side` followed by `sales` or `purchasing`. All three go on the command for the cold-start-interview skill from anthropics/claude-for-legal:

```
/commercial-legal:cold-start-interview --check-integrations
```

```
/commercial-legal:cold-start-interview --side purchasing
```